**Claude Haiku 5.5: Anthropic's small model**

Claude Haiku 5.5 is a small language model from Anthropic. Developers select it in a Messages API request by setting the model to `claude-haiku-5-5`. When Anthropic announced it as its new small model, the company described it as "cheaper, faster, and more capable than any small model we've shipped before." That comparison is made against Anthropic's own earlier small models.

The model is built for work that is high in volume and sensitive to cost, where a system makes many calls and the price of each call matters. Anthropic gives four examples of such work: summaries, classification, database queries and subagent tasks. A subagent task is a piece of work handed to one agent as part of a larger job.

Cost is central to how Anthropic positions the model. By the company's account, Claude Haiku 5.5 costs around 75% less to run than Claude Haiku 4.5. The figure is approximate and is stated as an average, so it describes the overall comparison between the two models rather than the saving on any one request.

Claude Haiku 5.5 is offered in five places. It can be used on the Claude API, on Claude Platform on AWS, through Claude in Amazon Bedrock, through Claude on Google Cloud, and through Claude in Microsoft Foundry.